**Q: Say I've got a rough project brief and a pile of existing MeisterTask work. Could my assistant set up the new project for me and also dig up related stuff while we talk?**

MeisterTask's Claude marketplace listing claims both, provided the MeisterTask MCP server, which connects a MeisterTask workspace to an AI assistant, has been authorized. For the setup, the assistant can take a brief or a goal and plan and structure a project from it, creating sections and tasks "in seconds," in MeisterTask's words. For the digging, it can search across tasks, projects, and notes and bring the relevant context into any conversation. With both, a brief becomes a structured project while related existing work is available in the same chat.